Halfway through a study-guide search tool for his chemistry students, a teacher named Dario starts sketching a helper function. He has read that the lists of numbers representing his text should all have the same length as arrows, and he assumes the rescaling is his job.

Usually it is not. The operation is called normalization, and it scales each vector to a magnitude of 1.0. According to Claude Academy's "Building with the Claude API" course, in its walkthrough of retrieval-augmented generation (RAG), the embedding API, which turns text into these vectors, typically performs normalization automatically, so the developer does not need to worry about the math. In the course's two-number example, [0.97, 0.34] becomes [0.944, 0.331], and [0.30, 0.97] becomes [0.295, 0.955]. Both results can be drawn as points on a unit circle. Dario can most likely drop the helper, keeping in mind that "typically" does not mean always.